Someone who joins a Model Context Protocol (MCP) meeting, posts on the project's Discord, or works in any repository under `github.com/modelcontextprotocol` is held to the same set of rules in all three places. No participant is outside their reach, whatever the venue. These rules are the MCP project policies, and meeting agendas from Group Leads and Facilitators point attendees to them.